**A `git push` that arrives behind a `cd`**

When code written by Claude in Claude Code's experimental Code Mode pushes from a folder called `app`, the command text handed to your hook can be `cd 'app' && git push`. The push is the second part of a combined command, not the whole of it. Bash rules already examine every part of a command. Any `PreToolUse` hook you use to permit or refuse shell commands needs to do the same part-by-part check.